Upgrading a web search or web fetch tool to a version dated `_20260209` or later can get a Claude API request rejected if the request also declares an older version of the code execution tool, the sandbox where Claude runs code. An application that needs that sandbox for its own data analysis, file processing or visualization has to declare a compatible version next to those web tools. The compatible versions are `code_execution_20260120` and later:

```json
{
  "tools": [
    { "type": "code_execution_20260120", "name": "code_execution" },
    { "type": "web_fetch_20260318", "name": "web_fetch" }
  ]
}
```